**I asked Claude Slides for a deck on our new pricing strategy, and what came back was bland filler that skipped everything I actually care about. Is it just bad at this?**

A generic Claude Slides deck that misses your points means Claude had little to work from. The fix is to supply more material and ask again. Give it your notes, the source file, or the earlier conversation in which you worked through the ideas.

For your pricing deck, that could mean attaching the strategy memo or pasting in your rough notes, then repeating the request. It also helps to say what the deck is for and who will read it, since more context produces a better deck.